**The token exchange succeeds, then my Files call comes back 403. Should I suspect the JWT from my identity provider?** *Messages calls work with the same token.*

Look at the scope first. With Workload Identity Federation, the `oauth_scope` on the federation rule fixes which Claude API endpoints the minted access token may call, and a request to an endpoint outside that scope returns HTTP 403.

Your symptoms fit a `workspace:inference` rule, which covers Messages, Models, and the OpenAI-compatible chat endpoint but not Files. To confirm, read the `scope` field in the response from `POST /v1/oauth/token`, which reports the scope that the matched rule granted. If it says `workspace:inference`, the workload needs a rule with `workspace:developer`, which includes Files.